**What to put in a request to Claude**

*First week using Claude with chat and Cowork combined. What should I actually say when I hand it a job?*

In the unified Claude experience, where chat and Claude Cowork share a conversation, you type what you need in the message box and cover three details. State the desired outcome, meaning what you want to end up with, such as "a one-page summary" or "a spreadsheet with a tab for each region". Name the format for delivery, for instance a Word document, a slide deck, or a message you can paste into Slack. Then identify the inputs Claude will need: the files, links, or apps it should work from.